The Zoho Books plugin for Claude tracks receivables, the money that customers owe a business. Its Claude marketplace listing says that the user can see unpaid invoices, overdue invoices and outstanding balances. The same feature, titled "Track receivables", also lets the user get a payment reminder drafted for each customer, all through a chat with Claude connected to Zoho Books.